Six columns let a reader compare an income statement line with both an earlier period and the budget. Two hold the current and prior period amounts, two hold the variance in dollars and in percent, and two hold the budget amount and the budget variance in dollars. Figures are stated in thousands unless a note says otherwise. A sample row:

```
  Product revenue             $XX,XXX    $XX,XXX    $X,XXX     X.X%       $XX,XXX   $X,XXX
```

This multi-column layout is the template that the `financial-statements` skill in Anthropic's finance plugin gives Claude.